`How Claude participates` is a per-channel Claude Tag setting, and choosing `Only when @-mentioned` makes Claude mention-only for everyone in that Slack channel. No organization-wide version exists. It can be set on the channel's General tab in Organization settings, on the channel's Configure page, or by telling Claude Tag in the channel. When `Channel member edits` is set to `Block`, the last two routes don't work for channel members, though a channel manager can still use the Configure page.